# Decision record: shipping a desktop agent before zoom support exists

**Situation.** Our agent uses Claude Opus 5.5 with the Claude API's computer use toolset. Our capture service returns only downscaled full-screen images, and the same request declares a custom tool named `type`.

**What zoom requires.** The `zoom` member receives `region: [x0, y0, x1, y1]` and must return just that area at full resolution, scaled to fit our normal screenshot dimensions with the aspect ratio intact. Its purpose is to let Claude read small text and dense UI. We can't produce that image yet.

**Decision 1: withhold the member.** All members start enabled, `zoom` included, so doing nothing would leave Claude with a tool that always fails. We turn it off in `configs`:

```json
{
  "type": "computer_toolset_20260801",
  "configs": { "zoom": { "enabled": false } }
}
```

**Decision 2: answer unexpected calls anyway.** Should Claude call a withheld member, or one we never implemented, that block receives a `tool_result` with `is_error: true`.

**Decision 3: route on two fields.** The toolset has 17 member tools, one per action. A call is a `tool_use` block naming the member in `name`, marked with `"toolset_name": "computer"`, and its `input` has only that member's parameters. There is no `action` field to switch on. Routing on `name` alone was rejected because a custom tool may share a member's name, as our `type` tool does. Matching against a fixed list of names was rejected as a way to recognize computer actions because a later toolset version can add members. The dispatcher therefore keys on the pair (`toolset_name`, `name`).